**Q: New gateway admin here. What do I change on the server side of a Claude apps gateway so it logs spend per team?**

Set `billing_group_tag` to a short label in the `admin:` block of `gateway.yaml`, then redeploy:

```yaml
admin:
  billing_group_tag: team
```

The label stays between Claude Code and the gateway. Expect one side effect if this is the first `admin:` block in your `gateway.yaml`: spend tracking also turns on when you redeploy, and developers see their spend in Claude Code's `/usage`. Every gateway replica and each developer's machine needs Claude Code v2.1.327 or later. After the redeploy, developers run `/login` or wait for their sign-ins to renew, and the `attributionProject` key in their Claude Code settings names the identity provider group to log.